# Troubleshooting: a tool class cannot be instantiated (Anthropic Java SDK)

**Background.** In tool use with Claude, developers supply JSON schemas for external tools or functions. The model uses those schemas to work out when and how to use a tool, and it can respond with call instructions and parameters in place of ordinary text. The Anthropic Java SDK can generate the tool from a Java class: fields define the parameters, and the snake-case form of the class name is the tool name.

**Symptom.** The tool input in a response can't be deserialized into an instance of a class declared like this:

```java
public class WeatherApp {
    class GetWeather {
        public String location;
    }
}
```

**Cause.** `GetWeather` is a non-static inner class. The SDK depends on the Jackson Databind library, `com.fasterxml.jackson.databind`, to deserialize tool inputs, and Jackson can't create instances of such classes.

**Fix.** Mark the nested class `static`, or move it out to be a top-level class:

```java
public class WeatherApp {
    static class GetWeather {
        public String location;
    }
}
```

**Related checks**

- *The tool name doesn't match the class name.* This is expected. `GetWeather` yields the tool name `get_weather`, so code that compares names should use the snake-case form.
- *A parameter is missing from the tool.* Look at the class's fields, since the parameters are derived from them.
- *The model's JSON has to match the schema.* That need is met by tool use's "strict" mode, which makes the model's JSON output follow the schema given in the input parameters. It is a separate matter from how the class is declared.